Two and a half hours in the car became working time for a business analyst at Mid-Ohio Food Collective. He was heading home after several hours visiting a food bank in northeast Ohio, and he talked with Claude along the way. Director of Software Engineering Mark Mollenkopf, whose account appears in Anthropic's case study, said the analyst had a functioning prototype ready to send him when Monday morning came. The conversation on the drive took place in Claude voice mode.